**Checking balance, period, coding and memo before finalizing**

Before a journal entry is finalized in Anthropic's finance plugin, its mechanics are verified. The debit and credit totals must match, and the entry must sit in the right period. Each account code has to be valid and point to the correct general ledger account, and department or cost center codes must be right too. Amounts need correct calculation and supporting detail, and the memo must be clear and specific enough for an audit. These items belong to the review checklist of the plugin's `journal-entry` skill.